While debugging an inventory agent for a warehouse, a developer knows that earlier reasoning was discarded but wants a hint about what changed in the request.

Some Claude API responses offer one. On models with preserved thinking, such as Claude Fable 5.2, an edit to earlier content invalidates later `thinking` blocks. Some responses that report such a drop, or a 400 when `prefix_mismatch_behavior` is `"error"`, include a response header named `anthropic-thinking-prefix-mismatch`. Its `pattern` field hints at the shape of the edit, and `changed_validated` points to the first changed path in the request.

Anthropic has not published this header, and it may change or stop without notice. The developer can log it whenever it appears, while building alerts on diffs of consecutive requests and on the `input_transformations` response field (beta header `thinking-binding-controls-2026-08-01`).